`api-connection-validation` is a skill that Automations.app includes in its Claude marketplace plugin, API Connections - Automations.app. It designs an API health check that is both bounded and read-only. The check verifies four items: the identity of the account, the approved scopes, the selected resources and a real data response.